**Q: When I paste a big log into the Claude Code chat box in VS Code, can Claude tell it apart from my own words? And is anything stripped out?**

Claude Code 2.1.280 addressed both points in the VS Code chat box. A paste is marked when it runs over 800 characters or over 2 line breaks, and the marking lets Claude distinguish it from what you typed. Crossing either threshold is enough. The release also added cleanup of invisible Unicode formatting and tag characters. They are removed from pasted text with a notice, and they are removed from anything else before it is sent.